According to the `cease-desist` skill in the `ip-legal` plugin of Anthropic's `anthropics/claude-for-legal` repository, trademark rights are territorial, and "a US registration does not travel." The skill treats copyright differently: it is multilateral under Berne, yet its enforcement is specific to each jurisdiction. Statutory remedies, including US §504 statutory damages, turn on local law.